**Asana stories endpoints**

A story in the Asana REST API is an entry in a task's feed, and its `type` is either `comment` or `system`. The endpoint reference of the asana-api skill, in Anthropic's claude-tag-plugins repository, lists these calls:

```
GET    /tasks/{task_gid}/stories
POST   /tasks/{task_gid}/stories
PUT    /stories/{story_gid}
DELETE /stories/{story_gid}
```

The `GET` returns comments and system activity, offset-paginated. The `POST` adds a comment from `text` (plain) or `html_text` (rich) and returns `201`; only comment stories can be created. `PUT` edits your own comment, and `DELETE` removes it.